Four `session.status_*` events report session state on the Amazon Bedrock stream of Claude Managed Agents (beta). `session.status_running` means the session is active and the agent is working. `session.status_idle` means the agent has paused and awaits user input. `session.status_rescheduled` means the session is recovering from an error state and is rescheduled for execution. `session.status_terminated` means the session ended, through an error or through completion.